**Onboarding note: your first week owning our Claude API bill**

Welcome. Before you touch model choice or architecture, confirm two things in every service: prompt caching is on, and the prompts carry no unneeded tokens. Both steps are free for any workload on any Claude model. Caching, which bills a repeated prompt prefix at a discounted cache-read rate, comes ahead of every other lever and was usually the largest one in Anthropic's measurements. Multimodel designs such as an advisor or an orchestrator apply to narrower cases.

For a sense of scale, look at Anthropic's internal, directional DeepResearch Bench II runs. A Claude Fable 5.1 task priced at $40.58 USD without the cache discount came to $5.64 USD with it. Claude Sonnet 5.5 dropped from $5.13 USD to $1.05 USD. Cache reads supplied between 89% and 93% of input tokens in those runs.

Next, compute the same share for each of our agent loops and compare it with these marks from a full day of real traffic:

- The median loop read 84% of its input from the cache.
- The top 10% of loops, whether coding or not, read 94% or more.
- Deep in a task, a well-built loop pays full price on under 1% of its input.

A loop under about 80% probably has something breaking the cache, so investigate it before tuning anything else.

Our chat assistant needs separate attention because a person waits between its turns. The default cache lifetime is 5 minutes, and a 1-hour duration exists at a higher write price (2x the input price instead of 1.25x). Count the gaps between consecutive requests in real conversations and choose the duration from those counts.